Where do you click to shut down a tunnel to your private MCP servers for good? In the Claude Console, go to the list on the MCP tunnels page and find the tunnel by name. An MCP tunnel is the Claude Platform feature, in research preview, that routes traffic to those servers. Be certain first: the shutdown is irreversible, and connections stop being accepted right away. The control is in that tunnel's row menu and is labeled **Archive**.